The ClickHouse connector is a listing in the Claude marketplace that links Claude to a user's ClickHouse Cloud databases. Its one-line summary reads "Query and explore your ClickHouse Cloud data". Once the connection is in place, the user works with that data through natural conversation with Claude. The listing covers browsing organizations, services, databases and table schemas, running read-only SQL queries, monitoring service backups, reviewing billing costs and inspecting ClickPipe configurations.